**Bringing an oversized subdirectory CLAUDE.md under the limit**

Claude Code hands Claude only the start of an on-demand CLAUDE.md or rules file that exceeds the per-file size limit (40,000 characters with a 200K context window). There are two remedies: shorten the file, or relocate some of its content into rules files, which are measured against the limit individually. First confirm that the file really is too long by getting its character count from Bash or Zsh with `wc -m path/to/CLAUDE.md`.